**Q: My agent runs on a server but the person answering its questions sits in a browser. Is there an example of getting the questions across and the answers back? Bonus points if it asks before it charges ahead.**

Anthropic's AskUserQuestion Previews demo, in the `anthropics/claude-agent-sdk-demos` repository, shows both. It round-trips questions from the Claude Agent SDK's `canUseTool` callback to a browser over WebSocket, so a question travels out to the browser and the answer comes back to the callback.

For your bonus request, the same demo uses plan mode to steer Claude toward asking clarifying questions before acting. The app itself is a branding assistant that displays its options as HTML preview cards. It's intended for local development only, not for production deployment or use at scale.